**The two components of Image Upscaler, compared**

The Image Upscaler plugin in the Claude marketplace includes two parts, and its listing describes them in different ways.

| Component | What the listing says about it |
|---|---|
| Megascenes Upscale | It connects to megascenes.com. |
| image-upscaler | It is for use whenever someone asks for an image to be upscaled, enlarged, enhanced, sharpened or made higher resolution, for print or a large screen. |

Megascenes Upscale is described by what it reaches. Its entry names a single site, megascenes.com. The plugin as a whole is presented as working on images held in the user's MegaScenes library, which it enlarges, enhances and sharpens to 2x or 4x for print, wallpapers and 4K screens.

The image-upscaler entry is instead described by when it applies and what it yields. Its description is written as an instruction that begins "Use whenever the person asks", followed by the kinds of request it covers. It then states the form of the output, which is a finished file.

Suppose a user asks for a MegaScenes library image to be made higher resolution so that it can be printed. That wording falls within the image-upscaler description, and print is one of the purposes it names. The result described for such a request is a finished file, and the plugin's listing gives 2x and 4x as the available enlargements.